Furniture retailer Nadia has a headset catalog app but no headset on her desk today. She needs to pick up a sofa model, slide it around, enter a promo code, and confirm that enlarging it with both hands works.

An Apple Vision Pro simulator in the iOS Simulator pane of Claude Code Desktop maps most of this to mouse and keyboard. The pane is in public beta on macOS, and visionOS testing needs Claude Desktop v18.35363.0 or later.

Clicking the simulator's screen taps, and typing enters text. Clicking and holding acts as pinch and hold, while dragging acts as pinch and drag, which suits moving the sofa. The **Home** button under the screen opens Home View. For the two-handed zoom, Nadia asks Claude to zoom.